**What does an organization webhook endpoint object look like in the Claude Admin API, and which parts do I supply?**

Organization webhooks are in beta on the Claude API. Besides the `url`, you supply `enabled_events`, an array of event type strings that needs one or more entries on create. `name` and `description` are optional and for your own use.

Anthropic sets `id` (prefixed `wep_`), `created_at` and `updated_at`. `state` is either `enabled` or `disabled`. `disabled_reason` explains why Anthropic disabled the endpoint and is otherwise empty. An excerpt:

```json
{
  "id": "wep_011CZkZDf8HnUq2mTxRbVn4s",
  "enabled_events": ["external_storage.failed"],
  "state": "enabled",
  "disabled_reason": ""
}
```